Reading through his organization's activity log, an administrator named Marcel spotted a key for a new pool of Claude Code machines that nobody on his team remembers requesting. It is labeled "Initial key".

That label has an ordinary explanation. In the Compliance API activity feed (`GET /v1/compliance/activities`), a `claude_code_runner_pool_secret_minted` activity records the minting of a registration key, the key that runners present to join a self-hosted runner pool. Its optional `label` field holds the label the key was minted with, and the key minted automatically when a pool is created carries the label "Initial key":

```json
{
  "type": "claude_code_runner_pool_secret_minted",
  "runner_pool_id": "ccpool_01HX...",
  "label": "Initial key"
}
```

Marcel can compare the entry's `runner_pool_id` with the `claude_code_runner_pool_created` activity for the same pool. His scripts should also handle entries where `label` is missing or null.